After years of reading charts and reconciling conflicting physician notes, a clinical abstractor hears that his hospital may adopt AI for registry work. He worries that his experience will be set aside and that he will only approve whatever the software produces.

One abstractor at Carta Healthcare spoke to this concern when describing Lighthouse, the company's clinical data abstraction platform, which uses Claude: "Lighthouse doesn't replace my judgment. It enhances it."

The platform's design explains the remark. For every data point Lighthouse extracts, abstractors see the supporting evidence and Claude's rationale, so they can validate findings and apply clinical judgment instead of simply accepting outputs. When an abstractor finds a registry field extracted incorrectly, the explanation of why becomes a direct input to how Claude handles that field. The quotation appears in Anthropic's April 8, 2026 article on Carta Healthcare.